**Q: Are denied file opens in Claude.ai logged?**

Yes. The Compliance API's activity feed records a `claude_file_access_failed` activity when a user is denied access to a file in Claude.ai. To list only those:

```
GET /v1/compliance/activities?activity_types[]=claude_file_access_failed
```

The `claude_file_id` field names the file the user was denied, in a form such as "claude_file_01HX...". The optional `claude_artifact_id` and `claude_project_id` fields give the artifact or project the file was accessed through, if any. Do not use `filename`: it is deprecated and always empty, because the file's display name is intentionally omitted.